**Q: How does the Claude API's beta organization API represent who created an API key?**

It uses an object called `BetaAPIKeyCreatedBy`, which describes the actor that created the object. It has two fields:

- `type` gives the type of the actor that created the object. Its value is either `"service_account"` or `"user"`.
- `id` is a string holding the ID of the actor that created the object.

Read together, the two fields identify the creator: `type` tells you whether it was a service account or a user, and `id` tells you which one. This creator `type` is separate from `BetaAPIKeyType`, which describes the type of the API key itself.